**Q: Our Claude deployment is on Foundry, hosted on Azure. The newest web search class in the C# SDK is the safe pick, right?**

Not on that platform. Foundry deployments hosted on Azure use `WebSearchTool20250305()`, and so do Vertex and older models. The later class, `WebSearchTool20260318`, is the variant with dynamic filtering, meant for Claude 4.6 and later models, Fable and Mythos included. Check both the model and the platform before choosing, since a recent model on Vertex or Azure-hosted Foundry still takes the earlier class.

Web search is a non-beta feature of the Claude API C# SDK, so it goes through `client.Messages.*`. Where the dynamic-filtering variant applies, the tool is wrapped like this:

```csharp
new ToolUnion(new WebSearchTool20260318())
```